Starting a new internal investigation matter takes an intake, a checklist of sources and an investigation log that persists. In Anthropic's claude-for-legal repository on GitHub (anthropics/claude-for-legal), one skill handles all three of these opening steps. It belongs to the Employment Counsel plugin, whose identifier is `employment-legal`, and it is called `investigation-open`.